**People keep telling me to "read the system card" for Claude Fable 5. I've never opened one. What's actually in it? Is it where I get token limits and prices?**

The system card is about safety. It sets out the safety evaluations and the deployment decisions for Claude Fable 5 and also for Claude Mythos 5, the model offered separately for defensive cybersecurity workflows to organizations verified through Anthropic's verification programs. You can read it at https://www.anthropic.com/claude-fable-5-mythos-5-system-card.

For limits and prices, here are the Claude Fable 5 numbers: a 1M-token context window, 128K tokens of max output, $10 per million input tokens and $50 per million output tokens. The full price list is on the Claude Platform Pricing page, https://platform.claude.com/docs/en/about-claude/pricing.